If Claude runs a plugin install through its Bash tool, or a hook runs it, the flag for skipping confirmation has no effect, because Claude Code ignores it inside a session. To approve a plugin's displayed install command without being asked `Run this command now?`, run the install yourself in your own terminal. The flag to add to `claude plugin install` is `--yes`, short form `-y`.

```bash
claude plugin install formatter@my-marketplace --yes
```